A freelance developer named Tomás is writing a report script for a client whose Slack workspace is managed with Terraform. He needs to read three of the workspace's per-setting entries, and he would rather write one helper function than three.

One helper is enough, because the three entries share their attribute names. On the `anthropic_beta_claude_tag_slack_workspace` resource of the Anthropic Terraform provider, which describes a connected Slack workspace, `sources.instructions`, `sources.model` and `sources.reply_mode` each contain the same six nested attributes, all read-only:

```text
default
slack_channel
slack_default
slack_grid_channel
slack_parent_channel
slack_workspace
```

Tomás can loop over this one list for all three entries: `sources.model.slack_default` has counterparts in `sources.instructions.slack_default` and `sources.reply_mode.slack_default`. Since the provider is beta software and breaking changes are possible, he should recheck the six names after an upgrade.